**Three event names begin with `message_`. What does each do?**

*Printing `event.type` on a Claude API stream in Python shows them mixed in with the content block events.*

Those three describe the message as a whole, as opposed to an individual block of content:

| Event | What it carries or signals | Notes |
| --- | --- | --- |
| `message_start` | Message metadata | Fires once, at the beginning |
| `message_delta` | Message-level updates | Contains `stop_reason` and usage |
| `message_stop` | The message is complete | Fires once, at the end |

So `message_start` and `message_stop` mark the two ends of the stream, and `message_delta` is the one to watch for the reason the response stopped and for token usage. The incremental content itself travels in a separate event, `content_block_delta`.